`usageTags` is the Claude Desktop on 3P setting where administrators define usage tags (beta), the labels that users fill in so the organization can see what work costs. It holds an array with one object per tag:

```json
{
  "usageTags": [
    {
      "name": "client",
      "required": true,
      "chatsAndSessions": "required",
      "header": "X-Client"
    },
    {
      "name": "team",
      "values": ["Audit", "Tax"],
      "chatsAndSessions": "optional"
    }
  ]
}
```

This configuration creates a free-text `client` tag and a `team` tag limited to two choices. Tags need Claude Desktop 18.57950.1 or later, and versions before 19.28495.1 ignore `chatsAndSessions` and `header`.